`/clean_gone`, a slash command in the Commit Commands plugin from the Claude marketplace, removes local git branches that have been deleted from the remote repository:

```
/clean_gone
```

It is the plugin's cleanup command, alongside `/commit` and `/commit-push-pr`, which create commits and pull requests.